# Component View and Client View: Events and Joining Compared

The Zoom Meeting SDK for Web embeds Zoom meetings in a web application through one of two views. Component View offers flexible, embeddable UI components, while Client View offers the full-page Zoom meeting experience. The partner-built Zoom plugin in Anthropic's knowledge-work-plugins repository documents both in its Meeting SDK web reference, and the two differ in how they listen for events and how they join.

| | Component View | Client View |
|---|---|---|
| Object | client from `ZoomMtgEmbedded.createClient()` | `ZoomMtg` |
| Subscribe with | `client.on(...)` | `ZoomMtg.inMeetingServiceListener(...)` |
| User joins | `user-added` | `onUserJoin` |
| User leaves | `user-removed` | `onUserLeave` |
| Other events shown | `connection-change` | `onUserIsInWaitingRoom`, `onMeetingStatus` |
| Password key in join | `password` | `passWord` |

Both subscription methods take an event name and a callback. In Component View the callback receives a payload, and for `connection-change` the connection state is in `payload.state`. In Client View, `onUserIsInWaitingRoom` covers the waiting room and `onMeetingStatus` reports changes in meeting status.

```javascript
// Component View
client.on('user-added', (payload) => {
  console.log('User joined:', payload);
});

// Client View
ZoomMtg.inMeetingServiceListener('onUserJoin', (data) => {
  console.log('User joined:', data);
});
```

Joining differs in style as well. Component View awaits `client.join()` with `sdkKey`, `signature`, `meetingNumber` and `userName`, and it exits with `client.leaveMeeting()`. Client View's `ZoomMtg.join()` reports its outcome through `success` and `error` callbacks, and it takes `meetingNumber`, `userName`, `signature`, `userEmail` and `passWord`. The signature is obtained from the auth endpoint, the authentication backend that the Meeting SDK requires. Code moved from one view to the other has to change the password key, since Client View spells it with a capital W.